**Two reasons `workflow_run.phase_ended` is sent**

`workflow_run.phase_ended` has two triggers in Claude Managed Agents (beta): the workflow, a program the agent wrote, left a phase (a named stage of the run), or the run's end closed a phase that was still open. Because of the second trigger, each phase that starts also ends, and it does so before `workflow_run.status_ended`. The event doesn't indicate whether the phase's work completed.